The `hooks` directory of a plugin is copied by Claude Desktop to the host of an SSH remote session together with files that a hook wrote there on the device, such as logs or state. Whoever administers the host can read them. The copy stays on the host for at least 30 days after its last use, or permanently if no session starts there again. Have hooks write outside the plugin's directory, for example in `${CLAUDE_PLUGIN_DATA}`.